A subtitle-translation service fills a settings dropdown with the available Claude models by calling `GET /v1/models`. The developer reused paging code that looks for a `next_page` field, finds none, and wonders how to tell whether more models remain.

The Models API uses a different cursor scheme from the `page` and `next_page` one that many Claude API list endpoints use. The Message Batches API and several Admin API endpoints share this other scheme:

| | Many list endpoints | Models, Message Batches, several Admin API endpoints |
| --- | --- | --- |
| Query parameters | `page` | `after_id`, `before_id` |
| Response fields | `next_page` | `has_more`, `first_id`, `last_id` |

The dropdown code should read `has_more`, `first_id`, and `last_id` from the response and send `after_id` or `before_id` in place of `page`. The service's history of translation batches from the Message Batches API needs the same handling. Each endpoint's reference page gives its exact pagination fields.